**Could you give me some concrete examples of what teams run through Claude's batch API? I'm trying to spot candidates in our backlog.**

Look for bulk work whose results can wait. Typical jobs for the Message Batches API fall into four groups:

- **Large-scale evaluations:** processing thousands of test cases.
- **Content moderation:** analyzing large volumes of user-generated content asynchronously.
- **Data analysis:** producing insights or summaries for large datasets.
- **Bulk content generation:** writing text in quantity, such as product descriptions or article summaries.

None of these needs an immediate response, so each can be submitted as a batch of Messages requests and collected later, at 50 percent lower cost. Most batches finish in less than 1 hour.